Two frontmatter fields separate Claude Code command files from skills: `name` and `paths` are accepted in a skill's `SKILL.md` but not in `commands/*.md`. The remaining YAML frontmatter fields are accepted by both file types: `description`, `when_to_use`, `argument-hint`, `arguments`, `disable-model-invocation`, `user-invocable`, `allowed-tools`, `disallowed-tools`, `model`, `effort`, `context`, `agent`, `background`, `hooks`, `shell`, `metadata`, `license`, and `compatibility`. Those shared fields plus `name` and `paths` make up the full list for `skills/<name>/SKILL.md`.